Change inflation means enlarging a patch so that it appears big enough to measure, and eval hill-climbing of a Claude-powered app rules it out. The temptation arises when no single failure behavior loses enough score to clear the noise floor, the range in which chance decides results. The loop handles that situation as a stall instead. Failures get categorized right away, and the round's status message offers the user more reps (repeated runs per case) or more cases, which are what lower the floor.